**Illustrated field guide as a chatbot: can the figures go in too?**

*Hi! I'd love readers to ask Claude questions about my 200-page birding guide, pictures included, but I worry a huge prompt means slow answers.*

Prompt caching on the Claude API is suited to this. You can include complete long-form material, images too, without increasing response latency. Embed the entire document in the prompt and let readers ask it questions. Books, papers, documentation and podcast transcripts work the same way.

Caching also makes room for detailed guidance. Add extensive instructions and procedures, and where developers often supply one or two examples, include 20+ diverse, high-quality sample answers for better performance. Keep the guide's text and images identical between calls, since hits need an exact match within the cache lifetime (5 minutes by default).